Group structure in Claude Enterprise is the set of groups defined inside a company's organizations, and it is one of four rollout settings that are hard to undo. Most controls attach to groups. In addition, changing a live IdP-group-to-role mapping, which ties an identity provider (IdP) group to a role, shifts access for every member that the mapping covers.